About a minute per ten rules is the pace quoted for reviewing business rules in the code-modernization plugin for Claude Code. A person starting the review is told up front how many rules are coming, so the time can be estimated from that count. When the count is zero, because nothing undecided remains in the selected scope, Claude is instructed to report that and name the command to run next. Both instructions belong to the rule-selection step of the plugin's `modernize-review` command.